**Programmatic tool calling compared with a classic loop**

Programmatic tool calling, where Claude writes a script that calls your tools in a code execution container, was measured against a classic one-call-per-response loop in a Claude Academy demo recorded in September 2026 on claude-sonnet-5. Both runs used the same question, the same tools and 41 tool calls. The classic loop took 42 requests, 1,124,799 input tokens and $2.29. Programmatic tool calling took 3 requests, 28,486 input tokens and $0.0667. Costs used September 2026 prices, code execution time is billed separately from tokens, and newer models may give different results.